**Q: What's the right way to keep picking up changed chats from the Claude API's compliance chat list? I currently loop over batches of users.**

Drop the loop and poll org-wide. Call `GET /v1/compliance/apps/chats` without `user_ids[]`, set `order_by=updated_at`, and pass each response's `last_id` as the `after_id` cursor on the next call:

```http
GET /v1/compliance/apps/chats?order_by=updated_at
GET /v1/compliance/apps/chats?order_by=updated_at&after_id=LAST_ID
```

This returns the same chats across the whole organization in a single request stream. It replaces combining `user_ids[]` with `updated_at.*` filters, which is deprecated and rejected with HTTP 400 after 2026-09-22. Chats reappear after a new message, a move into or out of a project, or deletion in claude.ai. Other edits, such as a rename, are not guaranteed to bring a chat back.